**Collecting phase 2 to phase 3 pairs in a drug class**

Phase 2 to phase 3 pairs within the class anchor the model in the Clinical Trial Forecast skill (anthropics/life-sciences), so trials of related drugs are pulled whatever the condition. Claude picks 5-25 drugs that share the target or pathway or compete directly, adds the drug under test if it is public, and omits old generics with huge unrelated trial footprints. Each entry names one drug by INN or sponsor code in the registry's spelling; brand names, class names and doses are not allowed. This list is `registry.pathway_interventions` in `project.json`.